**`anthropic-version` and `anthropic-workspace-id` on List Models**

`anthropic-version` and `anthropic-workspace-id` are the two request headers defined for the Claude API's List Models endpoint, `GET /v1/models`, which lists available models. Each one takes a string value, and each one is optional for this endpoint. The request below sends `anthropic-version` with the value `2026-10-21` and leaves the workspace header out.

```bash
curl https://api.anthropic.com/v1/models \
    -H 'anthropic-version: 2026-10-21' \
    -H "Authorization: Bearer $ANTHROPIC_API_KEY"
```